**After older messages get summarized, my agent still resends Claude's reasoning from the last few turns. What has to be switched on for that reasoning to stay usable?**

That feature is compaction and preserved thinking. The API writes a summary (the compaction block), and thinking blocks in the turns you keep after it can remain valid. Call the Messages API with the beta header `compact-2026-09-04`, on a supported model such as Claude Fable 5.1. The feature is in beta and limited to select models. In the Python SDK:

```python
import anthropic

client = anthropic.Anthropic()

summary = client.beta.messages.create(
    model="claude-fable-5-1",
    max_tokens=16000,
    system=SYSTEM,
    betas=["compact-2026-09-04"],
    thinking={"type": "adaptive"},
    messages=history[:2],
    compaction={"type": "summarize"},
)
```

Here `SYSTEM` is your system prompt and `history[:2]` holds the messages to summarize. The header alone isn't enough: the kept turns must directly follow the summarized messages and be sent unchanged.